**Q: Someone switched off "Let Claude work across apps" for our organization. Is that logged anywhere I can query?**

Yes. The activity feed of Anthropic's Compliance API, served by `GET /v1/compliance/activities`, has one activity type for each direction of that toggle. `org_work_across_apps_disabled` means the organization's "Let Claude work across apps" setting was turned off, and `org_work_across_apps_enabled` means it was turned on. You can request both with the `activity_types[]` filter:

```
GET /v1/compliance/activities?activity_types[]=org_work_across_apps_disabled&activity_types[]=org_work_across_apps_enabled
```

Each record includes an `actor`, and both types carry `previous_value` and `current_value` fields. Those two fields are optional booleans that can also be null, so your code shouldn't assume they are filled in. The `type` alone already tells you which way the setting moved.